**In what order do tool messages go back to Claude, and when do I stop?**

*Anthropic Rust SDK, tool already attached to `params`.*

Claude's reply goes first, and your tool results follow as a user message. Resend, and repeat for as long as `stop_reason` is `Some(StopReason::ToolUse)`. Once the loop exits, `reply.text()` holds the final answer. Both `params` and `reply` must be `mut`, and `GetWeather` below is the tool's input struct with a `city: String` field:

```rust
let mut reply = client.messages().create(&params).await?;
while reply.stop_reason == Some(StopReason::ToolUse) {
    let results = reply
        .tool_uses()
        .map(|call| {
            let GetWeather { city } = call.parse_input()?;
            Ok(call.result(format!("It's sunny in {city}")))
        })
        .collect::<anthropic::Result<Vec<_>>>()?;
    params = params
        .add_message(reply)
        .add_message(MessageParam::user(results));
    reply = client.messages().create(&params).await?;
}
println!("{}", reply.text());
```

The Rust SDK is in beta.